# Questions and answers on media pacing in the Linux Zoom Video SDK

These answers come from the Linux Video SDK raw data guide in the Zoom plugin, found in Anthropic's knowledge-work-plugins repository.

**How is incoming video limited to a target frame rate?**
An example named `ThrottledRenderer` measures, in `onRawDataFrameReceived`, the time elapsed since the last rendered frame, using `std::chrono::steady_clock`. Its `target_fps_` is 30, and it returns without rendering when the gap is too short:

```cpp
if (elapsed.count() < (1000 / target_fps_)) {
    return;  // Skip frame
}
```

With integer division, a target of 30 fps puts the threshold at 33 milliseconds.

**How is outgoing audio paced?**
The virtual mic example, which injects custom audio, sends 16-bit PCM at 32000 Hz in 10 ms chunks from `onMicStartSend`. It sleeps for 10 milliseconds after each send:

```cpp
int chunkSize = sampleRate * 2 / 100;  // 10ms chunks (16-bit = 2 bytes)
for (int offset = 0; offset < length; offset += chunkSize) {
    sender_->Send(audioBuffer + offset, chunkSize, sampleRate);
    std::this_thread::sleep_for(std::chrono::milliseconds(10));
}
```

The factor 2 is the number of bytes in a 16-bit sample, which makes each chunk 640 bytes at 32000 Hz.

**How do the two techniques differ?**
The video example discards early frames that the SDK delivers, whereas the audio example sends every chunk of its buffer and waits between sends.

**Where does incoming audio arrive?**
It comes through callbacks on `IZoomVideoSDKDelegate`. Mixed audio is delivered to `onMixedAudioRawDataReceived(AudioRawData* data)`. Audio for an individual user is delivered to `onOneWayAudioRawDataReceived(AudioRawData* data, IZoomVideoSDKUser* user)`.